**Q: Here's my worry. I fiddle with a query builder made by the Playground plugin, copy the prompt and paste it into Claude. How would Claude know what my tables look like?**

The data-explorer template addresses this directly. It is the Playground plugin's template for Claude Code playgrounds (interactive single-file HTML pages) about queries, APIs, pipelines and structured configuration. It tells Claude to include the schema context, meaning table names and column types, in the prompt output so that the prompt is self-contained. The copied text therefore carries two things: a specification of what to build, written in place of the raw query, and the schema details that the specification depends on.